Analyzing research data can mean sorting observations into themes, deciding which findings take priority, picturing how the user experience unfolds over time, and working out what users are hiring a product to do. The techniques for those four tasks are, in the same order, affinity mapping, the impact/effort matrix, journey mapping and jobs to be done. Together they make up the analysis framework of user-research, a skill in Anthropic's Design plugin.